**`classifierContext` in a Claude Code PostToolUse hook**

`classifierContext` is a `PostToolUse` hook output field, requiring Claude Code v2.1.236 or later, that sends a short note about a tool call's result to the auto mode classifier instead of to Claude. The classifier uses it when reviewing later actions.

```json
{
  "hookSpecificOutput": {
    "hookEventName": "PostToolUse",
    "classifierContext": "This query ran against the staging database, not production."
  }
}
```

The classifier reads the content as information from the application hosting the session, so don't copy untrusted tool output or third-party text into it. Limit it to a brief assertion about this one call, with no unrelated messages or stream of events.